**3 to 10 times more tokens**

A typical multiplier of 3 to 10 times separates the token use of several coordinated agents from that of one agent doing an equivalent task, according to Anthropic. The extra tokens go to the separate context that every agent requires, to the messages agents send each other in order to coordinate, and to the summaries written whenever results change hands. Anthropic states this range in its January 23, 2026 article "Building multi-agent systems: When and how to use them."